**HTTP 410 while paging through per-user cost**

An HTTP 410 status partway through paging `GET /v1/organizations/analytics/user_cost_report`, the legacy per-user cost report for Claude Enterprise plans, is the response to an expired cursor. The data behind the report refreshed, and the cursor sent as `page` is no longer valid. Resuming from the middle is not possible, so the client has to begin again at the first page. The value that expired is the `next_page` cursor from an earlier response.